Three teams at an insurer face different moves. One wants the same language on a newer version, another wants to rewrite its programs gradually in a different language, and the third wants to start over with a new design. Each asks which command fits.

The code-modernization plugin's `modernize-assess` command routes its recommended modernization pattern to a build command by the kind of move:

| Kind of move | Command |
|---|---|
| A newer version of the same technology (or its supporting platform) | `uplift` |
| A rewrite in another technology, piece by piece | `transform` |
| A rebuild on a new architecture | `reimagine` |

The first team's move maps to `uplift`, the second's to `transform` and the third's to `reimagine`. Claude is told to name the route in the Recommended Modernization Pattern section of `ASSESSMENT.md`, next to a one-paragraph rationale.